Individual parts of the Model Context Protocol (MCP) project, for example an SDK or the documentation, have people who are responsible for them. Those people hold write/admin access to the repositories in their care and are allowed to set up component-specific processes. They reach the position by appointment from the Core Maintainers, the group in charge of protocol evolution and project direction. The governance proposal SEP-932, a Specification Enhancement Proposal from 2025-07-08 now kept as a historical record, calls this role Maintainer.